**When top-level `cache_control` is a no-op**

The top-level `cache_control` field normally makes the Claude API place a prompt cache breakpoint automatically on the last cacheable block. If the last block already holds an explicit `cache_control` marker with the same TTL (cache lifetime), the field does nothing. If the two TTLs differ, the request fails with a 400. In the example, both settings use the default 5 minutes, so automatic caching has no effect.

```json
{
  "cache_control": {"type": "ephemeral"},
  "messages": [{"role": "user", "content": [
    {"type": "text", "text": "Hi", "cache_control": {"type": "ephemeral"}}
  ]}]
}
```